**The buying agent on claude.com's Contact sales page**

The buying agent is a chat option offered on the Contact sales page of claude.com. It appears under the heading "Skip the wait," followed by the line "Chat with our buying agent and get started in minutes." A "Chat now" prompt accompanies the offer. The estimate of minutes is Anthropic's own claim, made on that page.